A geneticist planning a trial in a rare inherited condition intends to strip names from every blood sample and assumes the protocol needs only one line about it. The FDA protocol template in the clinical-trial-protocol skill, from Anthropic's anthropics/healthcare repository, suggests going further in Section 10.1.3, Confidentiality and Privacy.

First, it suggests describing whether identifiers will be attached to data and samples, or whether the data will be coded or unlinked. Second, if the data are unlinked or coded and additional information is available, it suggests discussing whether that information might make specific individuals or families identifiable. The examples it gives are age, ethnicity, sex and diagnosis.

He therefore states how his samples will be handled, names the additional details that will accompany them, and discusses whether those details could point to a particular person or family.